Organization Admin is the Claude Console role required of whoever gets the setup file and connects the Amazon S3 bucket for customer-owned storage in Enterprise Frontier Safeguards (beta). The Admin API has its own requirement, in two parts. Every request in this setup uses an access token with the `org:admin` scope, and the account that owns the token must have the admin role.